**Getting differences back already sorted**

Devon supports three department heads as their finance partner. His usual headcount comparison produces one long list of mismatches, and he spends an afternoon labeling each row by hand before anyone can act on it.

If his Claude Cowork prompt lists the categories he wants, the reconciliation comes back already tagged. Four categories give business partners the answers they need:

- **Hired-not-planned:** unplanned hires.
- **Open reqs:** budgeted heads still open.
- **Ghost roster:** roster entries with no payroll.
- **Miscoded contractors:** contractors recorded as FTE (full-time equivalent).

Devon includes them in the request like this:

```
list every difference (unplanned hires, budgeted heads still open, roster entries with no payroll, contractors miscoded as FTE)
```